**Availability of the RBAC Groups API**

The RBAC Groups API, part of the Claude API, is available to Claude Enterprise organizations only. That restriction covers its beta Remove RBAC Group Member endpoint, `DELETE /v1/organizations/rbac_groups/{rbac_group_id}/members/{user_id}`, which removes a User from an RBAC Group. Being a Claude Enterprise organization is not sufficient for every group: membership of groups provisioned by an identity provider, marked with source type `"scim"`, cannot be modified via the API.